# Five mistaken assumptions about Workload Identity Federation limits

Workload Identity Federation (WIF) exchanges a JWT from your identity provider, called the assertion, for a short-lived Anthropic access token. These beliefs lead to rejected configuration or rejected exchanges.

**"`token_lifetime_seconds` can be a week."** The field is an integer between `60` and `86400`, meaning 1 minute to 24 hours, with `3600` as the default. A week is 604800 seconds, and Anthropic rejects that value at request time.

**"Any unexpired assertion is fine."** Anthropic also subtracts `iat` from `exp` and compares the result with the issuer's configured maximum. That maximum is 1 hour unless changed for the issuer in the Claude Console. Under the default, a JWT issued with an eight-hour lifetime fails even in its first minute.

**"Timestamps are judged to the second."** The assertion needs `sub`, an `iat` that is not in the future, and an `exp` that is in the future, but a 30-second leeway applies to `exp`, `nbf` and `iat`. An `iat` 10 seconds ahead is tolerated, while one two minutes ahead is not.

**"I can exchange the same assertion until it expires."** If it carries a `jti` claim, it is good for one exchange per issuer, and a repeat is rejected as a replay. The issuer's `check_jti` field governs this and is on by default. Assertions with no `jti` fall outside the check.

**"A rule with no workspace setting covers the whole organization."** Creating a federation rule requires either `workspace_id` or `applies_to_all_workspaces: true`, and the second is what enables it in every workspace. A `workspace_id` (`wrkspc_...`) names the workspace whose quota, billing and rate limits apply to minted tokens. It must be in the same organization and have the target service account as a member.